**Q: Our support team is curious about Zoom's co-browsing SDK, and I've been asked to summarize it. Beyond an agent viewing the customer's page, what can it do?**

The zoom-cobrowse-sdk skill in the partner-built Zoom plugin covers these Zoom Cobrowse SDK features, each with its own example:

- Annotation tools offer drawing, highlighting and a vanishing pen.
- Privacy masking masks sensitive fields, which are chosen with CSS selectors.
- Remote assist lets the agent scroll the customer's page.
- Multi-tab persistence keeps the session going across browser tabs.
- Auto-reconnection recovers the session after a page refresh.
- BYOP, short for Bring Your Own PIN, allows custom PIN codes with npm integration.

Masking has limits, according to the skill: text nodes, form inputs and select elements are supported, while `<img>` elements and links are not.